**How can I tell whether my project is a good candidate for Claude's threshold compaction before I wire it in?**

Ask whether it matches either of two patterns. The first is a chat-based, multi-turn product where you want people to stay in one chat for a long period, such as a writing assistant that someone keeps returning to in the same thread. The second is a task-oriented prompt that needs a lot of follow-up work, often tool use, and might exceed the context window, such as a coding task that involves many tool calls. Threshold compaction, a beta feature using the header `compact-2026-01-12`, is ideal for both, since it summarizes older context automatically when input tokens reach your threshold.